Organizations using ZDR cannot use the option for running Claude Code sessions on their own compute. Eligibility for the public beta, as Anthropic stated on August 6, 2026, covers organizations on the Claude Team and Enterprise plans, and even for them it is switched off by default. These are the availability terms for Claude Code self-hosted environments.